After closing one database injection hole in a university course portal, a student developer asks himself whether more are hiding elsewhere. Anthropic's guide "Using LLMs to secure source code" (May 27, 2026), written for work with Claude Opus, recommends having the model search for variants at two levels once the root cause is fixed. The first level is the same pattern: other call sites, or copies of the same buggy code in other places. The second is the same class: a codebase with one SQL injection vulnerability tends to have more of them. Afterward, the guide says to update the threat model, the document that decides what counts as a vulnerability in the system, with the validated findings and patches. That update closes the find-and-fix loop.